The CI guide of the Claude Security plugin for Claude Code warns that a required status check can turn green on a commit whose scan failed. Its examples are a manual run, a re-run, and another pull request with the same head. Among its precautions, it says to keep the `schedule:` and `workflow_dispatch:` triggers in a second workflow whose job has another name, to run only one copy of the job on pull requests, and not to build a step's name from a pull request's text.